**Claude Desktop: which key sets how long a sign-in session lasts?**

That is `inferenceSessionLifetimeSec`, the managed configuration key for the sign-in session lifetime. It takes an integer, and it was added in Claude Desktop v1.14271.0, released on 2026-06-18.

The long name is the one for MDM deployment through a plist or the registry. When the settings come from a local JSON file or from bootstrap remote configuration, the same setting is written `sessionLifetimeSec`, directly inside the `inference` object. Replace the placeholder below with your integer value:

```json
{
  "inference": {
    "sessionLifetimeSec": "<integer>"
  }
}
```